# Questions From New MCP Contributors

These answers follow the Model Context Protocol (MCP) roadmap last updated 2026-11-16.

**Does our group need a formal proposal before trying out an extension?**

No. A Specification Enhancement Proposal (SEP) does not have to come first. SEP-2133 allows experimentation in an `experimental-ext-` repository before a formal SEP exists.

**Who does SEP-2133 apply to?**

It applies to any MCP Working Group (WG) or Interest Group (IG). Both kinds of group can use it.

**I have an extension idea but belong to no group. Where do I start?**

Because SEP-2133 grants its allowance to WGs and IGs, joining one is a sensible first move, and it is also a way of participating in MCP in its own right. Look at the Working and Interest Groups page in the MCP documentation, and at the project's community channels.

**I would rather work on an SDK than write proposals. Is there a route for that?**

Yes. Contributing directly is one of the listed ways to participate, and SDKs are among the things it can target. The MCP contributing guide is the reference to consult.

**What else does the contributing guide cover?**

Besides the SDKs, it covers the MCP specification and tooling.

**Which group works on how extensions are defined?**

The roadmap assigns "the extension contract" to the SDK WG together with the Core Maintainers. That item includes which role an extension binds (host, client, server, agent), what SDKs must support natively, and how extensions are packaged. Like everything on the roadmap, it represents current thinking and may change.